**Someone on my team asked what terms cover the `cma-server` software before we install it. Does it have a license, and where can we read it?**

It does. The server software for self-hosted Claude Managed Agents is licensed under an agreement titled "Software License Agreement: Claude Managed Agents Server". Anthropic publishes it at https://www.anthropic.com/legal/self-hosted-managed-agents-license.

The server, `cma-server`, is the component you run on your own infrastructure in this setup. It serves the Managed Agents API, runs the agent loop, and stores agents, sessions, and each session's history. Access to the download itself is requested through your Anthropic account team.